**I'm the Owner of our Claude Team workspace. I opened a connector in the organization settings to block some of its tools, but the list is empty. Is something broken?**

When no tools are listed for a connector in **Organization settings > Connectors**, connect that connector with your own account first. Then go back to https://claude.ai/admin-settings/connectors, select the connector, and find **Tool permission restrictions** or **Tool permissions**. If you see tabs, look under **Tools** or **Configuration**.

From there you can select **Blocked** for each tool you want to restrict, such as the interactive tools that open the connector's app inside a conversation. This applies to Owners on Team and Enterprise plans, and the block covers everyone in the organization who uses the connector.